**`--stored-auth-only` in the MCP Inspector CLI**

`--stored-auth-only` is an MCP Inspector CLI flag that changes what happens when a token is missing: the command fails fast and does not start interactive OAuth. That behavior is the reason the flag belongs in CI checks of a Model Context Protocol (MCP) server, where it accompanies `--format json` output piped to `jq -e`.

```bash
mcp-inspector --cli --server-url https://api.example.com/mcp --transport http \
  --method tools/list --format json --stored-auth-only | jq -e '<filter>'
```

The `<filter>` placeholder marks the jq expression that states the assertion.